One follow-up step can remain after you build `ant`, the Claude API sign-in CLI, using `go install` (Go 1.26.11 or later is required): the folder holding the new binary has to be listed in `PATH`. If it already is, nothing more is needed. Otherwise run this line:

```bash
export PATH="$PATH:$(go env GOPATH)/bin"
```

The folder it adds, and the place where the binary was written, is `$(go env GOPATH)/bin`.